A comic-book archive sends scanned pages to Claude Sonnet 4.5, which transcribes speech balloons and reports where each one sits. The archive holds a Priority Tier commitment. Its owner saw a lower per-token price for Claude Sonnet 5.6 and cut next year's forecast to match.

The forecast should rest on measurement: compare token usage on a few whole requests, a step for every starting model. Relative to Claude Sonnet 4.5, the same text produces about 30 percent more tokens on Claude Sonnet 5.6.

Migrations from Claude Sonnet 4.6, Claude Sonnet 4.5, Claude Sonnet 4, or Claude Haiku 4.5 carry three more tasks. They budget for more text and image tokens. They update any code that rescales image coordinates, here the balloon positions. If a commitment exists, as it does for this archive, they plan capacity without Priority Tier.